**Managing what piles up in a Claude Managed Agents workspace**

A workspace that runs agents for real users collects resources as time passes, and someone has to see what is there, inspect it, change it and clear it away. Claude Managed Agents supplies five operations for that job: list, retrieve, update, archive and delete. As a group they are known as the resource lifecycle verbs, the management operations you use to clean up afterwards.